# Troubleshooting: a Claude batch request won't resume

This entry covers Resumable Messages (beta, header `resumption-2026-10-08`) in the Message Batches API. A resumption token is the value a paused response returns so that a later request can continue the turn.

**The result stopped early, and I can't find a token.**
First confirm where you are looking: the token sits in `token` under `stop_details.resumption` of a `succeeded` result's message, and a pause is signaled by `type` being `available`. Even with the feature enabled, a token isn't guaranteed. A batch request can stop early without one.

**Claude refused, and there is nothing to send back.**
That is expected. Refusals inside a batch come with no resumption token, so the request has to be retried as a refused batch request.

**My batch doesn't accept a token from a refusal.**
A refusal on `/v1/messages` can return an `available_on_other_model` token, used for a retry on another model. Batches don't take this kind of token. Send it to `/v1/messages`.

**The request failed with `resumption_token_unusable`.**
Check whether the turn changed endpoints. A turn that paused in a batch and was resumed on `/v1/messages`, or the reverse, might fail this way. Continue each turn where it paused. A turn that sets `fallbacks` or `speed` can't be moved into a batch at all.

**The token expired sooner than I expected.**
Its 24 hours run from the completion of the response that produced it, so part of that window can be gone by the time the batch ends. Create the next batch as soon as you have the results. The token needs to be valid only at batch creation.